A revenue operations manager keeps his team's account list tidy. He worries that every time a rep asks Claude about an unfamiliar company out of curiosity, a new record will appear among the accounts he maintains.

A lookup alone doesn't do that, according to the account-research skill of the Common Room plugin in Anthropic's knowledge-work-plugins repository. For companies the team doesn't have, the skill sends Claude to Prospector, part of Common Room's data. The skill states two things about it. Prospector holds only companies that aren't in the user's workspace, and reading it adds nothing to the workspace.

So a rep can research an unknown firm and the manager's list stays as it was. Saving is a separate step: the skill has Claude ask whether to save the company to Common Room, and create the record only if the user agrees.